**Background tasks in Claude Code**

Background tasks let Claude Code, Anthropic's AI coding agent, run long commands such as builds, test suites and dev servers while you continue working with Claude. The condition is that you must request background execution explicitly. Where you might have typed "run the tests", type this:

```
run the tests in the background
```

The conversation stays open while the command runs, so you can follow up right away with something like "while that runs, walk me through the auth module."